**Four security tasks with a guided workflow in Claude**

Surfacing the highest-severity open issues is one of four tasks for which a Reco customer has a guided workflow in Claude. The other three cover running a compliance gap analysis, investigating recent activity, and resolving an identity across systems. All four are included with the Reco connector in the Claude marketplace, whose MCP (Model Context Protocol) server connects Claude directly to the customer's Reco tenant.